A fresh, empty record of approvals for every toolset, and one toolset per user: that is the intended arrangement for approval callables in Anthropic's beta browser toolset (TypeScript and Python SDKs). The example achieves the empty record by declaring its `granted` set inside a factory function, so that each returned `confirm` callable owns a set of its own. The factory, to be called once per toolset, is `makeConfirm()` in TypeScript and `make_confirm()` in Python:

```typescript
const makeConfirm = () => {
  const granted = new Set<string>();
  return async (ctx: BetaConfirmContext): Promise<boolean> => {
    // decide, recording approvals in granted
  };
};
```